May this customer's requests leave the 30-day retention workspace yet? A platform on the Claude API faces that question for each end customer, meaning each of its customers who applied to Anthropic for zero data retention (ZDR). The answer is yes only if the user profile shows `active` at `programs.efs.features.data_retention_exemption.status`. An absent status counts as no, as does every other value, and then all requests stay under 30-day retention. A yes can be partial: when the end customer serves Claude to customers of its own, just the internal-use requests go to the workspace with ZDR.